Claude doesn't answer or close every comment thread on a Claude Code artifact, the interactive page a session publishes to claude.ai. Replying and resolving are restricted to threads you activated with an `@claude` mention or the **Send to Claude** checkbox. Where no one has activated a thread, resolving it is left to a person working on the page. When your session does post an answer (Claude Code v2.1.221 or later), your name is attached to it, and the thread shows the author as `Claude · via <your name>`.